**Cowork on a phone: does the Compliance API pick it up, or desktop only?**

It picks it up. The Compliance API captures Claude Cowork sessions run through Claude, Claude Desktop, and Claude Mobile, so coverage isn't limited to the desktop app. A task that a member runs in Claude Mobile is captured, as is one run in Claude Desktop. On Enterprise plans, members get Cowork on web and mobile only when an owner enables it, and on Team plans that access is in beta.